**I asked Claude Opus 4.8 to fix the heading style in one section, figuring it would obviously do the rest too. It changed only that one. Is something broken?**

Nothing is broken. Claude Opus 4.8 reads prompts literally and explicitly. An instruction given about one item is not silently extended to other items, and the model does not infer requests that you never made. You named one section, so one section was changed.

The literalism is particularly strong at lower levels of the effort parameter, the Claude API setting that trades capability for faster speed and lower cost. When you want wider coverage from Claude Opus 4.8, write the scope into the prompt, for example: "Apply this formatting to every section, not just the first one."